A Claude Platform workspace, a subdivision of an organization's API usage, can be assigned to a team or department for cost allocation and access control. For example, an engineering team can have developer access, a data science team can have its own API keys, and a support team can have limited access for customer tools. Workspaces can also follow projects or products: creating one for a specific project or product lets its usage and costs be tracked separately.